**`max_tokens`: a per-response stop**

Among the limits available for Claude API work, `max_tokens` is classed as a stop. The API enforces it on a single response, and the model cannot see it or pace itself against it. With thinking turned on, it counts thinking and tool calls in addition to visible text. A low value can therefore be used up before the answer begins, and the request ends with nothing written for the user. Treat it as a backstop set above what healthy responses need, never as a dial for lowering latency.